The `streaming` key under `inference.gateway` (`CMA_INFERENCE__GATEWAY__STREAMING`) has no single default on a self-hosted Claude Managed Agents server. Its starting value comes from the request format of the model gateway: `true` when `inference.gateway.format` is `anthropic-messages`, and `false` when it is `bedrock-invoke` or `vertex-raw-predict`. When the key is on, the server sends that format's streamed call, and replies come in as the model generates them. It applies only with `inference.provider: gateway`.